**Claude Code is definitely on my machine, so why does the background service error claim "claude native binary not installed"?**

When `background service exited before it became reachable` quotes this line, the timing of an npm install is the cause:

```text
Error: claude native binary not installed.
```

npm was swapping out the Claude Code binary just as the background service, which hosts background sessions, was being launched. What the service ran was npm's placeholder and not the real binary. Let the install finish, then open or dispatch the session again. Should the line keep appearing when no install is in progress, complete the npm install.